**How do human opinions end up shaping a language model? Could someone walk me through the mechanism?**

One technique for this is reinforcement learning from human feedback, or RLHF, which has been used to train Claude. It starts with a pretrained language model. Humans are given a set of two or more example texts and rank them. A reinforcement learning process then encourages the model to prefer outputs that resemble the higher-ranked examples. The aim is behavior consistent with human preferences, which can include following instructions more effectively or acting more like a chatbot. The human contribution takes the form of those rankings among example texts.